**Still pinned to `claude-opus-4-5-20251101`. Does SDK tracing support it?**

*We also have a job on `claude-haiku-4-5-20251001`. Upgrading models isn't on this quarter's plan.*

Yes to both. OpenTelemetry tracing in the Anthropic SDK, the feature that emits a span for each SDK request and each tool use run by the tool runner, supports six Claude 4.x models. Four are Opus models: `claude-opus-4-8`, `claude-opus-4-7`, `claude-opus-4-6` and `claude-opus-4-5-20251101`. The other two are `claude-sonnet-4-6` and `claude-haiku-4-5-20251001`. Your two pinned model IDs appear there exactly as you wrote them, so you can keep them. What you should bring up to date is the Anthropic SDK itself: setup starts with installing it or upgrading it to the latest version.